**Where do I control the rollout of the unified Claude experience for our Enterprise org? We use zero data retention for Claude Code, if that matters.**

It does matter. Organizations that use zero data retention for Claude Code stay on their current configuration, according to Anthropic's October 23, 2026 announcement of the unified Claude experience, which merges chat and Claude Cowork. In general, Claude Enterprise admins manage the rollout in Organization settings and control access to the unified experience by role. Anthropic also said existing Claude Enterprise customers would receive an email about the rollout for their organization, and the admin setup guide has the details.